**I've been estimating jobs for twenty years. What would Claude for Manufacturing actually do for someone in my seat?**

Anthropic's own example for the Claude for Manufacturing plugin is an estimator. In that example, the estimator has Claude do three things: read a customer's request, compare costs on similar jobs, and draft the quote. What comes out is a draft, and the plugin's skills are built to end with a person's review before work reaches a customer. Quotes are one of three document types the plugin drafts from the systems a company already runs; the other two are quality reports and supplier requests.